**Tool calls are slow. Any Academy lesson on latency?**

*Messages API, several tools per task, total wait too long. What should I study?*

Go to "Parallel tool calling: Cut the latency", a lesson in the Claude Academy course "Tool use with the Messages API" at academy.claude.com. As the title says, the course offers parallel tool calling as its technique for reducing latency. You will find it first in the group named "Parallel and streamed tool calls". The other lesson in that group, "Streaming tool calls: No more frozen spinners", targets a different symptom, a loading indicator that looks stuck, so start with the parallel lesson when the delay itself is your complaint.